Zoom Marketplace configuration is the first implementation step in "Building a SaaS App with Zoom OAuth Integration", a guide from the partner-built Zoom plugin in Anthropic's knowledge-work-plugins repository. Three settings are specified. The App Type is OAuth. The redirect URL points to the app's callback route, with `https://yourapp.com/oauth/callback` as the example. The required scopes, meaning the permissions the app requests, are `meeting:write`, `meeting:read` and `user:read`.